A game tools programmer likes to read the team's coding standards before starting a task, but he admits he forgets about half the time, especially when a small edit turns into a larger refactor. He wonders whether the standards load only when he remembers to ask.

With the Qodo plugin for Claude Code, there are two routes. The manual one is to run this command before starting a coding task, which loads the relevant coding standards:

```
/qodo-get-rules
```

The second route needs no command: the qodo-get-rules skill also triggers automatically during code generation and refactoring. The skill queries Qodo's rules database with semantic search and returns applicable standards ranked by relevance. He can run it up front when he wants to plan, and rely on the automatic trigger when he forgets.